**I'm generating a new SMTP password for self-hosted Claude Managed Agents on Docker Compose. Any characters or patterns to avoid?**

Watch where backslashes land. The password can't end with a backslash, and it can't have a backslash directly before a single quote. If the generator produces either pattern, generate again.

Single quotes are allowed but need escaping. On Docker Compose, the password goes in `.env` as `CMA_MAIL__PASSWORD`, wrapped in single quotes:

```text
CMA_MAIL__PASSWORD='your-password'
```

Write each single quote inside the password as `\'`. A password of `blue'sky7` becomes:

```text
CMA_MAIL__PASSWORD='blue\'sky7'
```